# Decision guide: inherit the marketplace default or set an organization-wide value?

In the Claude Enterprise Plugins API, a marketplace has a default installation setting for its plugins, and an installation setting governs who can use an organization-owned plugin. Each such plugin either inherits the default or holds an organization-wide setting of its own.

**Should the plugin track future changes to the default?** Leave the `organization` target unset. Writing to it ends inheritance even if you send the same value as the default.

**Should the plugin keep its value whatever happens to the default?** Set the `organization` target. The plugin's `organization_installation_preference_inherited` field turns `false`, and later edits to the marketplace default pass it by.

**Was the value set by mistake?** Remove it with `DELETE /v1/organizations/plugins/{plugin_id}/installation_settings/organization`. Inheritance resumes, and any group settings stay as they were.

**Which state is the plugin in now?** Call `GET /v1/organizations/plugins/{plugin_id}/installation_settings` with an Enterprise Admin API key that has `read:plugins`, and filter with `target_type` set to `organization`. No entry means the plugin is inheriting. Unfiltered, the list also includes each group's setting (`rbac_group`), ordered by `created_at` descending. The Python SDK method is `client.organization.plugins.installation_settings.list(plugin_id)`.

**Who ended the inheritance?** The setting object cannot say, since it stores no actor. Look for the `plugin_installation_preference_updated` event on the Compliance API Activity Feed. The plugin's `updated_at` is no help, as setting a value does not move it.

**How should a tool store these settings?** Key them by plugin ID and target together, because a setting has no `id` field.